In Anthropic's clinical-trial-protocol skill (anthropics/life-sciences repository), the missing-data section addresses covariates, dropouts and reporting. Missing covariates are handled by complete case analysis if few are missing, or by multiple imputation. Dropouts are examined by comparing time to discontinuation with KM (Kaplan-Meier) and log-rank methods, tabulating the reasons, and assessing whether differential dropout suggests informative missingness. Reporting describes the missingness patterns, n (%) missing, reasons by arm, sensitivity results and the impact on conclusions.